A developer building an MCP server for her company's booking system reaches a step that needs to happen in a web browser. She wonders whether her server can ask Claude Code to send the user there, and what the terminal will show if her server never learns that the step finished.

Claude Code 2.1.281 added MCP URL-mode elicitation, which lets a server ask Claude Code to open a browser-based flow. It applies on connections that use the 2026-07-28 protocol, so her server has to be connected on that protocol version. Her second worry is handled too: when the server has no way to confirm completion, Claude Code leaves no waiting dialog on screen.